**Is anyone in life sciences actually giving advanced AI to their researchers yet, or is it still mostly talk?**

According to Anthropic, it is already happening. Its guide "The Enterprise AI Transformation Guide for Life Sciences" says that life sciences organizations are putting frontier AI into the hands of two groups: their scientists and their regulatory teams. The guide also reports a result among the early movers, meaning the organizations that adopted first. Those organizations, it says, "are seeing real gains in how quickly they can work." The benefit that Anthropic names in that statement is speed, and the claim is Anthropic's own description of early adopters.